**Enabling annotations and masking by CSS selector in the Zoom Cobrowse SDK**

Masking in the Zoom Cobrowse SDK is configured with CSS selectors, supplied as an array, while annotations are switched on with a single boolean. A developer sets either one in the config object that goes into `new ZoomCobrowse(config)`. The Zoom plugin's API reference for the SDK, published in Anthropic's `knowledge-work-plugins` repository, names the two options as follows:

| Purpose | Type | Option |
|---|---|---|
| CSS selectors to mask | array | `masking.selectors` |
| Enable annotations | boolean | `features.annotations` |